**Finding a federation rule that was enabled in an extra workspace**

An ordinary plan stays silent when a person enables a federation rule in another workspace outside Terraform, and the Anthropic Terraform provider doesn't undo it. Terraform can reveal the addition only until the next apply, which writes the updated `workspace_ids` list to state. Before then, a refresh-only plan displays the extra workspace. To learn who changed where a rule is enabled, use the Compliance API, which keeps a record of these changes.

```bash
terraform plan                 # reports no changes
terraform plan -refresh-only   # shows the added workspace
```